The offer to create a matter, made by the `demand-draft` command in the litigation-legal plugin of Anthropic's claude-for-legal repository, has two results if the user accepts it. A matter row goes into the log file `matters/_log.yaml`, carrying this field:

```yaml
source: demand-letter
```

In addition, the file `matters/[matter-slug]/matter.md` links back to the demand letter's folder under `demand-letters/`, so the drafting history stays with the letter.